# Worked example: two issuers behind a firewall that limits outbound traffic

An operations team runs a self-hosted Claude Managed Agents server on a network that allows only approved outbound connections. Employees get tokens from one identity provider, and a build system gets tokens from another. Both providers become entries in `auth.issuers`, the list of OpenID Connect issuers whose tokens the server accepts. That list has no default and no environment variable, so the team writes it in the server's YAML settings file.

```yaml
auth:
  issuers:
    - name: staff
      issuer_url: https://login.example.com
      audiences: [cma-server]
      roles:
        - group: platform-team
          role: admin
    - name: builds
      issuer_url: https://builds.example.net
      audiences: [cma-builds]
      jwks_file: /etc/cma/builds-jwks.json
      roles:
        - group: release-jobs
          role: developer
```

Both entries carry the three required fields: `name`, `issuer_url` and `audiences`. The team picks `staff` and `builds` with care, because the name labels the issuer in log lines and is also recorded as part of the creator of each resource. Each `issuer_url` is copied exactly from the `iss` claim of a real token.

The entries get their signing keys differently. For `staff`, the server contacts `login.example.com` and also the `jwks_uri` host named in the issuer's discovery document, so the firewall must admit both hosts. For `builds`, `jwks_file` points to a JSON Web Key Set file. The server reads the keys from that file and never contacts the issuer.

`audiences` holds the values that a token's `aud` claim can carry. Someone suggests adding the client ID of an internal dashboard, which would let tokens that the dashboard already holds work on this server. The team declines, because the dashboard also sends those tokens to other services. The server accepts such tokens from anyone who holds one, so a client ID belongs in the list only if that application's tokens go nowhere else.